The new maintainer of an amateur football league's match-report writer on Azure wants to know which Anthropic account and workspace the app acts in, and for how long. The federation rule, part of Workload Identity Federation for the Claude API, answers each question. This example omits only its `match` block:

```json
{
  "name": "azure-inference-worker",
  "issuer_id": "fdis_...",
  "target": {
    "type": "service_account",
    "service_account_id": "svac_..."
  },
  "workspace_id": "wrkspc_...",
  "oauth_scope": "workspace:developer",
  "token_lifetime_seconds": 600
}
```

`issuer_id` points at the issuer record for the Microsoft Entra tenant, and `target` names the service account. The workspace and scope come from `workspace_id` and `oauth_scope`. The `600` sets the lifetime of the Anthropic access token that the exchange returns. It says nothing about the managed identity's Entra token. The Anthropic SDK refreshes the access token without extra code in the app.